**Q: I'm based in Germany and the Help Center article on Team plan billing says $25 a seat. Is that what I'll actually pay?**

Not necessarily. The Claude Team plan prices in the Claude Help Center's billing article are for customers in the United States, and they leave out any applicable taxes. The price itself, the currency you're billed in, and the way tax is handled all depend on your region. To find out what the Claude Team plan costs where you are, open claude.ai/upgrade, which displays current pricing for your location. Treat the dollar figures in the billing examples as an illustration of how charges are worked out, not as a quote for a German organization.